Before every tweak to a Claude workspace's output cap, a comic-publishing tool downloads all the workspace's custom limits and sends them all back, for fear that anything omitted will be wiped. It also checks whether a custom limit exists before trying to remove it.

Neither precaution is needed with the Rate Limits API. A request to `POST /v1/organizations/workspaces/{workspace_id}/rate_limits/{rate_limit_id}` touches only the limiter types named in its `limits` array, and the rest keep their current values. This body changes output tokens on a model group and leaves requests per minute and input tokens as they were:

```json
{ "limits": [{ "type": "output_tokens_per_minute", "value": 200000 }] }
```

Clearing is equally forgiving: a `value` of `null` for a limiter type that has no workspace override changes nothing. These Admin API updates take effect within about an hour and are not available on Claude Platform on AWS.